# The "bound to a different conversation" error in the Claude API

This 400 error reports that a thinking block failed the prefix check of preserved thinking, a feature of models such as `claude-opus-5-6` and `claude-sonnet-5-6`. The check fails when content before the block changed after Claude produced it, or when a thinking block between others was left out or moved. The message opens with the block's location and can continue by naming what changed.

```text
messages.1.content.0: Invalid `signature` in `thinking` block. The block is bound to a different conversation. Remove the block, or set `thinking.block_binding.prefix_mismatch_behavior` to "drop_block".
```